Model deprecations is the Claude Platform page where Anthropic lists every API deprecation together with recommended replacements. It's located at https://platform.claude.com/docs/en/about-claude/model-deprecations. The list exists because Anthropic retires older Claude models on a regular basis as safer and more capable ones launch. A developer can consult it to see whether a model in use has been deprecated and what Anthropic recommends in its place.